`connect-poptin-campaigns` is the connection skill in Email Campaigns - Automations.app, an instruction-only Claude marketplace plugin that requires Poptin to be connected separately. The skill connects Poptin for campaign work or troubleshoots that connection. As described in the listing, it chooses the right MCP (Model Context Protocol) endpoint, account or REST authentication, and it diagnoses missing tools.